**New admin here. What makes someone an "active user" in the Claude Enterprise Analytics API? Do they need to use every product?**

No, meeting any one of three conditions makes a user active for that day:

- The user sent one or more chat messages in Claude.
- The user had one or more Claude Code sessions, local or remote, that were associated with your Claude Enterprise organization and included tool use or git activity.
- The user had one or more Cowork sessions with tool use or message activity.

The qualifiers matter. A Claude Code session with neither tool use nor git activity doesn't meet the second condition, and neither does one that isn't associated with your Enterprise organization. A single chat message is enough under the first condition.